**Q: Rerunning the Claude Cookbook text-to-SQL notebook. Does it embed the whole schema again every time?**

It does not. The Text to SQL guide (Python, September 23, 2024) embeds the schema only when its vector store is empty. When the guide's `VectorDB` class is created, it loads any embeddings already saved in `./data/vector_db.pkl`, and the loading step is guarded by a check:

```python
vectordb = VectorDB()
if not vectordb.embeddings:
    # read tables and columns from SQLite into schema_data
    vectordb.load_data(schema_data)
```

On the first run the file is missing, so `vectordb.embeddings` is an empty list. The column descriptions in `schema_data` are then embedded with the VoyageAI `voyage-2` model and saved. On later runs the saved embeddings are reused and the block is skipped.